# Troubleshooting: Capability Errors From `sampling/createMessage`

This entry covers Model Context Protocol (MCP) sampling, in which a server requests a model response from its client, under the proposal SEP-1577 (created 2025-09-30). The SEP records the design as accepted, and the current MCP specification is the authority where the protocol has since changed.

**Symptom: a request with tools is rejected with an error.**
Look at the capabilities that the client declared. SEP-1577 placed tool use behind a new capability, `sampling { tools {} }`. When `clientCapabilities.sampling.tools` is missing, `sampling/createMessage` MUST throw an error if tools or `toolChoice` are defined. Send these params only to clients that declare the capability.

**Symptom: the error persists after `tools` was removed.**
Check whether `toolChoice` is still present, since it triggers the error as well. Its shape is:

```typescript
interface ToolChoice {
  mode?: "auto" | "required" | "none";
}
```

The three modes are meant to allow the common structured-outputs use case. Setting `mode` to `"none"` still defines `toolChoice`, so remove the param entirely for such a client.

**Symptom: no error appears for `includeContext`, although the client lacks the context capability.**
That behaviour is consistent with the final SEP. The proposal once had a rule that the request MUST throw when `includeContext` is `"thisServer"` or `"allServers"` and `clientCapabilities.sampling.context` is missing. The rule was struck out, so the error is not required.

A missing error does not make those values a safe choice. SEP-1577 soft-deprecates every `includeContext` value other than `"none"` and fences `"thisServer"` and `"allServers"` behind a capability. Servers SHOULD avoid both, because future spec releases may remove them.